**The managed-hook warning in `claude -p`**

The managed-hook warning is a message on stderr that Claude Code 2.1.348 (December 15, 2026) added to `claude -p`. It appeared when the run carried on even though a managed hook had failed in one of three ways: the hook couldn't run, it timed out, or it returned invalid JSON. On Windows the warning was narrower, appearing only with text output in a terminal.